A nonprofit coordinator looks over everything Claude has built for her: a one-off agenda, a donor dashboard, a sketch of a flyer, a volunteer reference page. She wants a simple way to sort them.

The Claude Code team, as Kevin Martin describes in his December 16, 2026 claude.com article, finds that artifacts (anything Claude makes for you) typically fall into two buckets. Ephemeral artifacts are useful for a short period, are not maintained, and are disregarded as time passes. Living artifacts provide lasting value over long periods, are frequently maintained or connected to live data, and are referenced or viewed often.

By that split, her agenda and flyer sketch look ephemeral, while a dashboard she maintains and opens often is living. The sorting can change, because the team notes that artifacts sometimes start as one kind and drift into the other.